**What stops Doppel's self-improving loop from gaming its own tests or overfitting?**

Anthropic's Doppel case study lists several guardrails. The loop may change detection logic, but it cannot change the evals it is graded against. The model proposing a change is never the model that approves it. Overfitting is caught by the sealed holdout set, which the system doesn't see: a change that fits only the examples it was shown appears there as a regression. Doppel also built a system that identifies noisy evaluation cases, gives them extra scrutiny and caches judgments at the case level. That yields the statistical significance of multiple evaluation runs at a fraction of the cost.